The category of a refusal can block a retry on another model in two ways on the Claude API. Some categories are excluded, so the server-side fallback beta never attempts them again. Others may lack a recommended model that is accessible to you, which matters when the request lets the API pick the model. For that second case, naming permitted fallback models explicitly is worth trying when your model has any: put them in `fallbacks` in place of `"default"`.